Picture a Claude API turn with two custom tool calls, a quick lookup and a report generator that takes a long time. The next user message has to include a `tool_result` for each call. For the slow one, that block can have `status: "running"`, with the finished output delivered in later messages. The optional feature that allows this for slow custom tools is named async tools.